**Minimizing thinking on models other than Claude Sonnet 5.5**

On a Claude model whose thinking is always on, the way to minimize thinking is an effort level of `low`. The setting that switches off up-front thinking on Claude Sonnet 5.5, `thinking: {"type": "between_tools"}`, doesn't carry over: every other model, Claude Sonnet 5.6 included, makes the Claude API return a 400 `invalid_request_error` saying the type is not supported. Such requests need either no `thinking` field or a thinking value valid for the chosen model.